Exact hex values and pixel sizes work better than words like "modern" or "clean" when specifying a design for the coding agent in Anthropic's archived re:Invent 2025 demo, according to that demo's build plan template. The advice applies to a design system spanning colors, typography, spacing, radii and shadows, component styles, animation, icons, and accessibility needs such as contrast ratios, keyboard navigation and ARIA. It appears in the `aesthetic_guidelines` element of `BUILD_PLAN_TEMPLATE.md` in riv2025-long-horizon-coding-agent-demo.